**Q: My web product has its own server. The Claude Console asks for an "Authentication mode" for Sign in with Claude. Which one, and what will it need from me?**

Pick a confidential client. For signing in with Claude (beta), that is the type for any app with a back end, meaning a server that you run.

Your back end then authenticates the app in one of two ways. It can send a client secret that you create in the Claude Console, or it can send a signed JWT known as a client assertion (`private_key_jwt`), issued by an identity provider such as AWS, Google Cloud, or Kubernetes.

One more consequence of the choice: Linked billing can be added only to a confidential client, never to a public one.